For every 400, the ops bot at a solar panel installer posts the same advice: "correct the request and resend." That suits most 400 Bad Request responses from Claude Platform's Compliance API, but it misleads in two cases. Both are marked by a code in `error.details.error_code`, so the bot can check that field first.

| Code | What changes |
| --- | --- |
| `transcript_page_read_limit_exceeded` | A page of a session's transcript is too large to read. Do not resend the same request. |
| `api_key_not_restricted_to_organization` | The key is the problem. Create a new key, then resend. |

For the second code, the replacement is a Console Admin API key created in the organization concerned, which is restricted to that organization. Without either code, the usual path holds: fix the request, or enable the Compliance API if the message says it is not enabled, then resend.